**Asking Claude to wait until it is called**

Four nurses who build a clinic's shift rota share a Slack message with Claude. They also chat there, and Claude answers some remarks that weren't meant for it. Leila wants it to speak only when called.

Claude Tag can be set to reply only to mentions in a whole group DM, a Slack direct message among several people. Leila mentions Claude at the top level:

```text
@Claude only reply here when someone mentions you.
```

Claude posts a card in the thread with **Confirm** and **Cancel** buttons. Someone must select **Confirm** within 30 minutes. That person needs a connected Claude account in the organization and can't be a Slack guest. The change applies to everyone in the group DM.

Claude can't make the change when a guest is present and Claude runs with channel-only access, or when an admin set **Channel member edits** to **Block**.